A product has sold out, and the e-commerce lead wants its Realize campaign paused today and resumed once stock returns. With the Realize Plugin from the Claude plugin marketplace, a request like that activates `manage-campaigns`. The component activates on any write-intent request, which means a request to change something, such as create, edit or pause/resume. It works through the write tools of the Realize MCP, the plugin's connection to `mcp.realize.com`. What it can create and update falls into three groups: Realize campaigns, native and display items, and account-level conversion rules. She can state the pause in natural language now, and the later request to resume is handled by the same component. Simply listing or inspecting campaigns is the job of the separate `campaigns` component.